**Does the agent need to push?**

An agent that reviews code in a mounted repository has no use for write access, while one that must push its changes does. The distinction matters in Claude Managed Agents (beta) because sandbox code can act on the mounted repository, fetching and pushing with its token, from the start of the session to its end. Leave write access off unless pushing is required. The credential suited to this is a fine-grained GitHub token with minimum permissions.